**The top-level `system` field and cache invalidation**

The top-level `system` field of a Claude Messages API request holds instructions that come ahead of every message, so it sits near the very start of the prefix that prompt caching hashes, right after `tools`. Any edit to it yields a different hash, even an edit as small as one appended sentence. The request then misses the cache for the system prompt itself and for each cached message that follows it.